**Who does what when an agent identity key leaks**

A self-hosted Claude Managed Agents server signs tokens that name its agents, and outside systems called receivers verify them against a published key set. Responding to a leaked signing key involves several people, and the operator can't finish alone: until a receiver gets the new set, it still accepts the leaked key.

**Server operator.** Act at once. Publish a key set whose only member is a new key, and restart every server so that it signs with that key. Make sure `published_key_files` doesn't list the leaked key. For each server, find `signing_key_id` in the log and compare it with the new key's ID.

**Web host maintainer.** Clear the cache of the host that serves the key set.

**Owner of each MCP server or gateway.** Three tasks, in this sequence:

1. Fetch the new set, or paste it in, now.
2. Confirm that no instance still holds the leaked key.
3. Revoke each session and credential that was issued in exchange for the operator's tokens.

**Administrator of each authorization server.** This role exists when the deployment uses workload authorization grants. The authorization server is then a receiver too, and so is the client registration behind each `client_id` setting. The operator sends this administrator every key set that gets published, during a leak and during a planned change alike.

A planned change reverses two of the operator's rules. There, servers hold off signing with the new key until all receivers have it, and the old key stays in the published set until the tokens that it signed have expired.